Claude Code on the web received two additions in Claude Code 2.1.345. A running subagent's panel gained a message box in most new cloud and Remote Control sessions, with Remote Control needing Claude Code v2.1.339 or later. Admins gained a "Retry on any runner" option, offered when a queued session in a self-hosted environment is being kept off runners that already failed it.